**Tutorial: turning a recipe into cited fields with the Claude Messages API and Python**

The goal is a dictionary in which every value taken from a recipe carries its citations, the pointers to the supporting text. Send the recipe to `claude-opus-5-6` as a `document` block with `"citations": {"enabled": True}`, followed by a prompt that names the fields and fixes the layout:

```text
Extract these fields from the document: servings, oven_temperature, ratio.
Answer with one line per field in the form "field: value", and cite the document for each line. After the colon, write only the value, with no explanation or quotation.
```

The reply arrives as text blocks, and their boundaries don't follow line boundaries. A cited block may hold a bare value or an entire line. This function takes the response's `content` array as JSON dictionaries:

```python
def cited_fields(content, wanted):
    lines = [["", []]]
    for block in content:
        if block["type"] != "text":
            continue
        for i, part in enumerate(block["text"].split("\n")):
            if i > 0:
                lines.append(["", []])
            if part:
                lines[-1][0] += part
                lines[-1][1].extend(block.get("citations") or [])

    found = {}
    for text, cites in lines:
        if ":" not in text:
            continue
        name, value = (s.strip() for s in text.split(":", 1))
        if name in wanted:
            found[name] = (value, cites)

    gaps = [f for f in wanted if f not in found or not all(found[f])]
    return found, gaps
```

The first loop rebuilds lines in order, opening a new one at each newline and giving a block's citations to every line its text touches. The second loop ignores lines without a colon and splits the rest at the first colon only, so "ratio: 3:1" keeps its value whole. Names outside `wanted`, such as a closing "Note: enjoy", are dropped.

The `gaps` list exists because the API guarantees neither a value nor a citation for each field. Inspect it before using the result.